An insurance-quote assistant written in Python is about to let its first brokerage pay Anthropic for the Claude requests it generates. The app needs some identifier on Anthropic's side that means "this brokerage."

That identifier is a user profile ID. Linked billing, in beta under Claude Platform OAuth, uses a user profile in your organization to stand for each customer. The Anthropic Python SDK creates one from a name and your own customer ID, `reference_id`:

```python
import anthropic

client = anthropic.Anthropic()

profile = client.user_profiles.create(
    name="Example Customer Inc.",
    external_user_details={"reference_id": "cust_2abc3def"},
)

print(profile.id)
```

The response's `id` looks like `uprof_01HV9Z`. Save it with the brokerage's record, since each create call produces a new profile. The client here uses your operator service account's federation settings from environment variables, so unset `ANTHROPIC_AUTH_TOKEN` and `ANTHROPIC_API_KEY`, which take priority over federation. If Anthropic limited your organization to billing customers, also send `"access_type": "passthrough"`.